**How to build a proposed payment run with the ap-processor skill**

These are the steps that the ap-processor skill in Anthropic's Small Business plugin gives Claude for assembling a payment run, meaning a batch of vendor bills proposed to the business owner for payment.

**Step 1. Take out the automatic exclusions.** Four kinds of bills stay out of the run:

- bills with unresolved exceptions
- bills with a low-confidence total
- anything already paid by card through Ramp or Expensify
- bills in active dispute

Tell the owner what was left out and why. The skill's Payment Run reference warns that "A silently dropped bill becomes a late bill."

**Step 2. Order the bills in four tiers.**

1. Already late: anything past due, with a note on how late it is and on any relationship risk.
2. Early-pay discount worth taking.
3. Due within the run window, which is normally the next 7 to 14 days.
4. Everything else, which is held.

**Step 3. Turn discount terms into dollars.** Terms written as 2/10 net 30 offer 2 percent off for paying within 10 days of a bill that is otherwise due in 30. On a USD 10,000 bill, that is USD 200 for paying 20 days early. The owner should be shown the dollar value, not the terms code.

**Step 4. Group by payment method.** Sort the run by how each vendor gets paid: ACH (bank transfer), check, card, or vendor portal.